Usage credit spend limits come in different types, for example organization, seat_tier, member, service or group. When the Claude Compliance API activity feed reports that a limit was created or changed, the record can say which of these types it concerns. That information is in the `limit_type` string, which appears on `extra_usage_spend_limit_created` and `extra_usage_spend_limit_updated` activities. Because the field is optional and can be null, some records will not state a type.